**Showing what Claude is working on without full summaries**

*Newbie here! My chat window streams from the Claude API, and while Claude thinks I'd love to show what it's busy with, minus the whole summary. Is there a setting?*

Thinking titles do this. Set `display` to `"titles"` in `thinking`, and send the `thinking-display-titles-2026-12-01` beta with the request, because the feature is in beta and the value needs it.

Two limits affect your interface. Only streaming requests get titles, and not every thinking block gets one, so the window has to cope with a block that has no title. Titles are requested in place of summaries, which is useful on Claude Opus 5.6 and Claude Sonnet 5.6, where each summary arrives after the reasoning ends.